A Slack thread can be running on any model and still depend on one specific model being available when a request touches your personal connectors, meaning the connectors on your own claude.ai account. Claude Tag (Claude in Slack) runs checks on channel tasks that use those connectors, and it runs them with Claude Opus 5. The thread's model makes no difference to this: what matters is that your organization has Claude Opus 5 turned on.